`blast-radius` is a sample Claude Code mod from Anthropic, that is, a plugin of JavaScript or TypeScript event handlers running inside Claude Code. It holds a risky shell command, such as `rm -rf` or a force push, and shows what the command would change. Buttons let you proceed or cancel. The sample is shared as is and without support in the `claude-code-playground` repository, and it runs with your permissions.